A game studio plans to point an agent at several community modding projects on GitHub to test them against a new engine build. Some projects belong to longtime partners, and others take patches from anyone.

Two precautions apply in Claude Managed Agents (beta). The studio should mount only repositories it trusts, and it should review `.claude/skills` before mounting any repository that accepts outside contributions.

The reason lies in repository skills, which are instruction folders containing a `SKILL.md` file. When a session in a cloud sandbox mounts a project through a `github_repository` resource, skills in the root `.claude/skills` directory load at session start without a review step. Anyone who can commit can add or alter them, and tools such as `bash` and `web_fetch` give those instructions real reach. For the openly patched projects, someone at the studio reads that directory before the session is created.